**Q: Our analysts are buried in dashboard requests, and someone mentioned L'Oréal had tackled this with AI. What did they actually achieve?**

Anthropic's December 9, 2025 article on enterprise AI agents reports that L'Oréal achieved 99.9% accuracy on conversational analytics. According to the article, this enabled 44,000 monthly users to query data directly instead of waiting for custom dashboards. Anthropic offered L'Oréal as its example from the retail sector, saying that retail was seeing gains similar to those it described at Thomson Reuters, eSentire and Doctolib. The article, "How enterprises are building AI agents in 2026," accompanies the 2026 State of AI Agents Report.